**Seeing and stopping standing work without admin rights**

A nurse scheduler joins a clinic's staffing channel in Slack and notices that Claude posts there on its own at regular times. One of the reminders is out of date. He isn't an administrator and assumes he has to file a ticket to find out what is running.

With Claude Tag, anyone in a channel can see its standing work by asking in that channel:

```text
@Claude what triggers do you have set up in this channel?
```

Claude lists the channel's scheduled jobs and watches. Anyone in the channel can then ask Claude to disable one, so the scheduler names the outdated reminder and asks Claude to disable it.

This listing covers the channel where he asked. The view of routines across the whole organization is the **Scheduled work** tab of the **Activity** page, which opens for Owners.